Funding, leadership changes and major press are the kinds of noteworthy findings that earn a place in a rep's weekly briefing, and less notable search results are left out. They come from a per-company search of `"[company name]" news` covering the last 7 days, plus a name search for recent posts or interviews when an attendee is an executive. In the Common Room plugin's weekly-prep-brief skill, this recency check ranks behind the data from Common Room itself.